**An app I use shows a thinking block error, and I can't touch its code**

*I'm not the developer. A writing tool built on Claude suddenly displays "Invalid `signature` in `thinking` block. The block is bound to a different conversation." Pressing send again gives the same message. What can I do?*

Start a new conversation, and tell the app's maintainer. This is a 400 error from the Claude API on models with preserved thinking, such as Claude Sonnet 5.6. It appears when something before one of Claude's thinking blocks changed after Claude produced it, or when a thinking block between others was left out or moved. Sending the same request again can't work, because the history still holds that change. The remedies, such as a request setting or a code fix, belong to whoever maintains the app.